A print shop's checker has to open each uploaded layout and read its raw bytes, but it sits behind a proxy that rejects big requests. In Inference hooks, the Claude Enterprise feature that consults an organization's AI security server, the beta **Send file content** switch supplies those bytes.

It adds the whole file to file frames, the messages sent for uploads, where the upload route can send it. That can include parts the app doesn't show. The switch suits only a server that needs the bytes and accepts request bodies up to 64 MiB. The developer either raises the proxy's cap to that size or lowers **Largest file size (MB)** so that frames fit.

Turning **Check files** off also switches **Send file content** off and lifts the size limit. Re-enabling **Check files** doesn't restore it; the developer must turn it on again.